The tool that Claude uses to finish an MCP server sign-in asks the user for confirmation as of Claude Code 2.1.323. The prompt appears even in bypass mode and auto mode. Some sessions have nobody to ask, with `dontAsk` mode given as an example, and for those the changelog directs users to the `/mcp` command.

```
/mcp
```